The CLAUDE.md file that Claude Code generates when you run `/init` (the command that scans your codebase and summarizes it) contains build commands, coding guidelines and project-specific patterns that Claude should follow. You can shape the result: when running `/init`, add special directions naming the areas you want Claude to focus on.

```
/init
```